**Q: I assume "stale" in rfq-to-quote means it gets auto-closed as a no-bid?**

No. The rfq-to-quote skill, part of the Claude for Manufacturing plugin, marks an inquiry stale when the customer hasn't answered within the set interval, and its rule is: "Stale is a visibility change, never a status change." Nothing in the chain cancels, declines, closes or no-bids an inquiry because a customer went quiet. The flag brings the RFQ back in front of the estimator, who decides what to do with it. The skill notes that letting an RFQ go quiet is how it joins the unbid book, and the unbid book is one of the chain's own metrics.